**Entra tokens last an hour, right? Then why does my new issuer accept a little over two?**

*Looking at the issuer that the Claude Console's Connect workload wizard made from the Microsoft Entra tile. The workload is an AKS pod.*

One hour is not a fixed figure. The `client_credentials` tokens that Entra issues to AKS pods on Entra Workload Identity default to a lifetime between 60 and 90 minutes. The wizard sets the federation issuer's `max_jwt_lifetime_seconds`, the longest token lifetime Anthropic accepts from that issuer, to `7500`, which covers that whole window.

The default can be stretched, though. A tenant token-lifetime policy or Continuous Access Evaluation (CAE) can extend a token past 7,500 seconds. Decode a real token and subtract `iat` from `exp` to see what your tenant actually issues.